A property management firm keeps leases, inspection notes and house rules in different forms, and its C# developer has written a separate text-extraction routine for each one before pasting the result into a prompt. He wonders whether Claude has a proper way to receive a document.

The Claude C# SDK has one block type for this job. A `DocumentBlockParam` goes into a user message's content, and its `Source` property is a union called `DocumentBlockParamSource`, meaning it holds exactly one of several types. There are five: `Base64PdfSource`, `UrlPdfSource`, `PlainTextSource`, `ContentBlockSource` and `FileDocumentSource`. A lease PDF that the app has already base64-encoded uses the first of them:

```csharp
new DocumentBlockParam { Source = new Base64PdfSource { Data = base64String } }
```

The outer block stays the same for every kind of document, and only the type assigned to `Source` changes.